Reading Slack messages, querying a database or searching Notion pages all require Claude to have real-time data access. Sending a notification, creating a GitHub issue or updating a project management tool requires it to act inside an external system. Anthropic's December 2025 article on skills and MCP servers assigns both kinds of need to servers built on Model Context Protocol (MCP), which it describes as extending what Claude is able to access and use.